**Turned on prompt caching for Claude last week and the pattern is all writes, zero reads. Where do I look first?**

Check whether the block carrying `cache_control` changes on every request, which is a common cause. Picture static system context in blocks 1 through 5 and a block 6 holding a timestamp plus the user's message, with the breakpoint on block 6. The first request writes an entry whose hash includes the timestamp. The second request has a new timestamp, so the hash at block 6 no longer matches. The system then looks back through blocks 5, 4, 3, 2 and 1, but no entry was ever written at those positions, since writes occur only at breakpoints. Each call pays for a fresh write. Moving the breakpoint to block 5 fixes it.